**Purchase routes for the Claude Enterprise plan**

Anthropic sells the Claude Enterprise plan through two main channels, called self-serve and sales-assisted. The product is identical in both: the feature set matches, and so does the seat pricing. What changes between them is how an organization buys the plan, pays for it, and manages it afterward.

The self-serve route is an online purchase at claude.ai/create/enterprise, with no sales involvement, and it starts at 20 seats. The sales-assisted route goes through Anthropic's Sales team and has a higher floor of 50 seats. An organization that wants 30 seats therefore meets the self-serve minimum but falls short of the sales-assisted one.

Timing of usage charges is the second major difference. On Enterprise, the seat fee covers access only, and usage in Claude, Claude Code, and Cowork is charged separately at standard API rates. A self-serve organization funds that usage in advance by purchasing credits upfront. A sales-assisted organization is billed monthly in arrears, which means that the charge follows the consumption it covers.

Because the features are shared, HIPAA-readiness is not a reason to prefer one channel. A HIPAA-ready configuration and a BAA (business associate agreement) are available on self-serve and sales-assisted plans alike, and eligible organizations enable the configuration and accept the BAA from organization settings.

One more route exists alongside these two: Claude Enterprise is also offered through the AWS Marketplace.